`/env` in Claude Code was extended to PowerShell tool commands in version 2.1.89 (April 1, 2026). Until then it had affected only Bash. The release also hardened the PowerShell tool on Windows against PowerShell 5.1 argument splitting: external-command arguments containing both a double-quote and whitespace prompt the user instead of being auto-allowed.